**`summaryInterval` in the Zoom RTMS OpenAI/GPT example**

`summaryInterval` holds the `setInterval` timer in the OpenAI/GPT summarization example of the Zoom plugin's RTMS skill. It fires every `5 * 60 * 1000` ms, returns without an API call when `transcripts` is empty, and otherwise sends the full transcript to `openai.chat.completions.create` with `model: "gpt-4"`.

```javascript
summaryInterval = setInterval(async () => {
  if (transcripts.length === 0) return;
  const fullTranscript = transcripts.map(t => `${t.speaker}: ${t.text}`).join('\n');
  const summary = await openai.chat.completions.create({
    model: "gpt-4",
    messages: [
      { role: "system", content: "Summarize this meeting transcript. Include key points, decisions, and action items." },
      { role: "user", content: fullTranscript }
    ]
  });
}, 5 * 60 * 1000);
```